Claude Opus 3 (`claude-3-opus-20240229`) was retired on January 5, 2026, and all requests to it return an error. The upgrade recommended at retirement was Claude Opus 4.5, launched November 24, 2025, which offers significantly improved intelligence at a third of the cost. Researchers can request ongoing access to Claude Opus 3 on the API through the External Researcher Access Program.